Stable owners using an equine boarding app upload their boarding contracts and get a short recap from Claude. One recap dwells on feeding schedules, the next on liability, and a third skips the monthly fee entirely. The developer suspects a bug.

The cause is the prompt, which never says what matters. A document has no single correct summary, and when Claude gets no clear direction it can be difficult for it to determine which details belong. For optimal results in legal summarization, the developer identifies the specific information wanted and gives it to Claude.

For this app, the owners agree on a list, which the developer writes in Python and includes in each prompt:

```python
details_to_extract = [
    "Parties (stable and horse owner)",
    "Fees (monthly board and extras)",
    "Care duties (feed, farrier, and vet)",
    "Termination (notice period)",
]
```